**Q: To estimate an untested Claude model's cost at low effort, I multiply its prices by my current best configuration's token counts. Anything wrong with that?**

There is if your current best, the incumbent, runs at a different effort. Project a candidate cell from billing texture: the tier's token prices multiplied by a measured token profile at the candidate's own effort level. A low-effort candidate should use the profile already recorded from a low-effort cell.

Borrowing the profile of an incumbent at higher effort inflates the estimate by roughly the effort ratio. One measured case came out 2.8× too high that way. With an effort-matched profile the verdict flipped, and the candidate projected cheaper than the incumbent.